Localizing a video game takes several Claude models at one studio: claude-haiku-5-5 for menu text, claude-sonnet-5-6 for dialogue and claude-fable-5-1 for lore. Violent scenes are sometimes declined, and the lead wants the SDK to try another model automatically, if those models qualify.

Client-side fallback fits. It is a beta SDK middleware that retries a refused request on the models a developer lists, and all three are supported. The supported models are:

- Fable: claude-fable-5, claude-fable-5-1, claude-fable-5-2
- Mythos: claude-mythos-5, claude-mythos-5-1, claude-mythos-5-2
- Opus: claude-opus-5, claude-opus-5-5, claude-opus-5-6
- Sonnet: claude-sonnet-5-5, claude-sonnet-5-6
- Haiku: claude-haiku-5-5

A retry carries the original request's settings, which a fallback model might not accept. If a 400 error results, change the named field on the fallback entry or set it to `null`.